**Quick answer or deep analysis: choosing a Claude feature for a career plan**

Someone building a career plan with Claude asks two kinds of questions. Some need a fast, narrow answer to anchor the plan in current facts, and those belong to Web Search. Others need a deeper examination, such as a close study of a target role or company, and for those the person should turn on Research. The deciding factor is depth. Users on the new Claude experience will not find a toggle for web search, because Claude runs searches itself when they would help.